**Self-check quiz: designing an Inference hooks integration**

These questions cover Inference hooks, the Claude Enterprise-only feature in which Anthropic sends each governed request to your AI security server for an allow or deny verdict. Answer each one before reading on.

**1. A background worker receives only the request body, without headers. Can it still identify the delivery?**
Yes. The body's `request_id` field holds the same value as the `webhook-id` header, so either one gives the delivery's unique identifier.

**2. Your server returns a 700-character `deny_reason`. Who reads it, and how much?**
The end user whose request was blocked reads it. Truncation applies at 500 characters, so the final 200 never appear.

**3. Which `deny_reason` is better: "R-22/match" or "Delete the pasted password, then resend your prompt"?**
The second. A scanner code means something only to the team that runs the server. The text should tell the user what to change, such as the kind of content to remove.

**4. An `inference_hooks_request_denied` activity appears in the Activity Feed. How do you find your server's matching decision?**
Read the activity's `reference_id`, then query your verdict store for the record saved with that value.

**5. Name two ways to capture transcripts, and say which one is push-based.**
You can poll the Compliance API, or you can run an Inference hooks server that always returns `{"action": "allow"}`. The second is push-based: frames arrive from Anthropic in real time without your system asking for them.